**The `setup` service in the MCP tunnel compose file**

`setup` is one of three services, with `cloudflared` and `mcp-proxy`, in the programmatic-access compose file for MCP tunnels on Claude Platform (research preview). It provisions the tunnel, using the same image as the proxy with a different entrypoint. The core of its definition is:

```yaml
  setup:
    image: us-docker.pkg.dev/anthropic-public-registry/images/mcp-proxy@sha256:d243d30642d39857a0579e465cb3b9bf3ae7c1141e83143bb6856777a31467a5
    entrypoint: ["/setup"]
    command:
      - init
      - --api-url=https://api.anthropic.com
      - --output=dir:/data
      - --token-version=1
    profiles: ["setup"]
```

Run it with `docker compose run --rm setup`.